**Organization policy in Claude Approvals**

An organization policy applies the same Claude Approvals rules across a GitHub organization from a single policy file. It lives in a config repository named `claude-config`, is written as `.claude/approvals.yml`, and has to be merged into that repository's default branch. Its rules apply only in repositories that have the Claude GitHub App installed, so setup includes installing the App on all of the organization's repositories.